The memory store in The Research Desk, a Claude Managed Agents workshop app, is shared by every session and persists across runs. It has two areas:

- `/companies/<TICKER>/…` for per-company notes
- `/memos/…` for memos

The head of research, the agent the user chats with, reads this desk memory and dispatches filing analysts where it needs fresh work.